# Worked Example: From Claude in Chat to a First Project

Priya has used Claude only in chat. She has a prompt that sorts customer messages into categories, and she now wants to build something around it. She has three questions, and each one corresponds to a topic in "Build with Claude", the Claude Academy collection (academy.claude.com) devoted to Claude Code, the Claude API, and agents.

**Question 1: "I have never called an API. Where do I begin?"**
Priya begins with the collection's Claude API material. Its starting point is the first API call, and it is meant to suit people who, like her, know Claude only from chat.

**Question 2: "Is my prompt any good, and which model should I use?"**
The collection teaches one method for both halves of this question: a small eval, meaning an evaluation or test, run on one's own data. For Priya, her own data is the set of customer messages that she wants sorted. She can use a small eval on those messages to test her prompt and to choose a model.

**Question 3: "My messages live in another service. Can Claude connect to it?"**
Priya can connect Claude to an outside service by building her own MCP server. MCP is an open standard, and connecting Claude to outside services through a server of one's own is a topic in the same collection.

Priya's plan therefore has three items: make a first Claude API call, run a small eval on her messages, and build an MCP server for the outside connection.